Short throwaway conversations, created only so that a session browser has something to list, call for low cost and speed. For that reason the Claude Cookbook's session browser tutorial (March 30, 2026) runs its Python Claude Agent SDK demos on the Haiku model `claude-haiku-5-5`. In a shipped product, the `model` option should instead be set to whatever suits the agent.

```python
from claude_agent_sdk import ClaudeAgentOptions

opts = ClaudeAgentOptions(model="claude-haiku-5-5", max_turns=1)
```